The grow-pipeline skill in Anthropic's Small Business plugin places a gate, a stop for the owner's input, after its Step 1 market read. Claude is instructed to show the owner the read and ask a single question: does it change who to target? When nothing material has changed, the instruction is to say so in three lines and continue. The skill treats a quiet market as a valid answer that does not stall the chain of steps that follows.